# Decision guide: message thread or no `thread` for async tools?

Async tools work on Claude Messages API message threads, with limits. A thread is opened by a create request and extended by continue requests. The limits mostly concern *late results*, the results you send in a later request for a tool call that was left running. Four questions settle whether to use a thread.

**How long do your calls run?** A thread has a short life, and a job that runs for minutes may finish after its thread is gone. The request with the late result then returns a 404 error. If most of your late results would meet that outcome, leave `thread` out and send the conversation without it.

**Is a call still running at a `compaction` block?** Then send the conversation without `thread`. A related limit applies to a thread that starts at a `compaction` block: a late result sent on it should be expected to return the 404 error with the code `thread_not_found`.

**Does the thread's `tools` include a server tool?** On such a thread, a late result that follows a response that ended the turn is also expected to return `thread_not_found`. Consider how often your results arrive at that point.

**Can your application replay?** Recovery means rebuilding the conversation from a copy that you keep and sending it, with the result included, as a new create request. That request accepts all the results that a request without `thread` accepts. Replay isn't always a one-time cost: the new thread can expire as well, and on some threads every request with a later result brings the error back.